**10 seconds and 30 seconds in Claude's OAuth flow**

A connector's server can complete an OAuth request successfully on its side and still have Claude treat the flow as a failure, if the response came too late. For a refresh token request, too late means beyond 30 seconds. For calls to the discovery, registration, and token endpoints, the cutoff is 10 seconds. These two values are Claude's endpoint latency limits for remote MCP servers that use OAuth.